**I entered our URLs under Tunnel OAuth configuration, so Claude's auto-connect should pick them up for our tunneled MCP server, right?**

It won't. Auto-connect, which is what Claude calls Enterprise Managed Auth (available on Team and Enterprise plans, and letting organizations connect users to a connector without OAuth consent), ignores the values under **Tunnel OAuth configuration**. The tunnel URLs have to appear in the metadata that you publish.

For a server behind an MCP tunnel, first route your authorization server through the tunnel. Then publish split metadata that contains the tunnel URLs, written in lowercase and with no port. Both `issuer` and `token_endpoint` need a hostname on the connector's tunnel domain, or Claude refuses the sign-in.